**Easily Confused Metric Pairs for Claude Support Chatbots**

**Deflection rate and escalation efficiency.** Both involve human agents, from opposite sides. Deflection rate is the percentage of inquiries that the chatbot handles successfully with no human stepping in, and 70–80 percent is the typical aim, depending on how complex the inquiries are. Escalation efficiency asks whether Claude recognizes the queries that do need a person. It weighs correctly escalated conversations against ones that should have been escalated and weren't, with a goal of 95 percent or higher.

**Sentiment maintenance and CSAT.** Both describe how customers feel, but the evidence differs. For sentiment maintenance, sentiment analysis tools score the opening and the close of a conversation, and the goal is a steady or improved result in 90 percent of interactions. The customer satisfaction score (CSAT) usually comes from surveys after the interaction, and the goal is 4 out of 5 or higher.

**Topic adherence and citation provision relevance.** Both look at what a reply contains, yet their denominators differ. In a car insurance chatbot, topic adherence counts responses: 95 percent should relate directly to car insurance or to the customer's specific query. Citation provision relevance counts only interactions where additional information could be beneficial, and aims for relevant links or sources in 80 percent of them.

**Average handle time and the rest.** Each metric above has a number attached. Average handle time (AHT), the mean time the chatbot needs to resolve an inquiry, has none, since issue complexity makes it vary widely. Its benchmark is relative: generally, aim to come in lower than human agents.